A university's IT group runs one Claude workspace per department. Its Java onboarding tool and its TypeScript admin panel both need the ceilings of a single department, but the developer has found only the SDK path for organization-wide numbers.

Workspace limits have their own path in the Anthropic SDKs: the Rate Limits API's workspace endpoints sit under `workspaces`, one level below `organization`.

* Java: `client.organization().workspaces().rateLimits()`
* TypeScript: `client.organization.workspaces.rateLimits`
* Python: `client.organization.workspaces.rate_limits`
* C# and Go: `client.Organization.Workspaces.RateLimits`
* PHP: `$client->organization->workspaces->rateLimits`
* Rust: `client.organization().workspaces().rate_limits()`

Although these endpoints concern a workspace, they are part of the Admin API and require Admin API credentials. A key scoped to a single workspace, such as the department's own workspace key, doesn't work with them.